On a very wide terminal, Claude's answers in Claude Code can stretch into long lines that are hard to read. Starting with v2.1.282, you can confine the running text to a set number of columns. The cap covers blockquotes, lists, headings, and paragraphs, while code blocks and tables go on using the whole width of the terminal. The key that sets it is `maxProseWidth`, and user, project, local, and managed settings files all accept it.